To let Claude answer questions from a knowledge base with a bare-bones setup, split the documents at their headings so that a chunk holds a single subheading's content and nothing else, create an embedding for each one, and retrieve matches for the query by cosine similarity. The Claude Cookbook guide on retrieval augmented generation from July 2, 2024 starts with these three steps and calls the result a basic RAG pipeline, sometimes known as "Naive RAG".